**TypeScript: handling streamed refusals that get past the retries**

A streamed Claude refusal can still arrive in TypeScript code that has automatic retries enabled, and by default the event produces a logged error. To react differently, supply a callback and check `kind`, which is one of `request_failed`, `chain_exhausted` and `no_credit_token`. The callback is `onError`, an option of the beta `betaRefusalFallbackMiddleware()`. That middleware receives its state through a request option named `fallbackState`:

```typescript
const state = new BetaFallbackState();
const options = { fallbackState: state };
```